Interpreter rules like `Bash(python:*)` or `Bash(node:*)` are, in Anthropic's assessment, essentially equivalent in practice to allowing any shell command. As of June 2026, Anthropic found that 43% of active command-line users had such rules and 5% allowed any shell command outright. Overall, 49.5% had manually created a Bash allow-rule of some kind, a share rising by roughly 5 percentage points every 5 weeks. These figures describe the settings files of Claude Code CLI users.